**Can't I assign `anthropic.BetaInputTokensTriggerParam{Value: 30000}` straight to `Trigger` when clearing tool results? Using the Anthropic Go SDK.**

Not directly. On `BetaClearToolUses20250919EditParam`, the Claude API's beta edit for clearing old tool results, `Trigger` is a union, so the input-token trigger has to be wrapped. The wrapper type is `BetaClearToolUses20250919EditTriggerUnionParam`, and the trigger goes into its `OfInputTokens` field as a pointer:

```go
Trigger: anthropic.BetaClearToolUses20250919EditTriggerUnionParam{
    OfInputTokens: &anthropic.BetaInputTokensTriggerParam{Value: 30000},
},
```

Your inner struct was right, and it only lacked the wrapper and the `&`. Don't repeat the pattern on the neighboring fields, since `Keep` and `ClearAtLeast` are plain structs. The edit needs the beta `anthropic.AnthropicBetaContextManagement2025_06_27` on `anthropic.BetaMessageNewParams`, and the request goes through `client.Beta.Messages.New`.